**Q: We're on Microsoft Foundry with Claude Opus 5.5 in fast mode. I went looking for a `speed` field to change for the Claude Opus 5.6 migration. Is that the right lever?**

On Microsoft Foundry it isn't. Speed there comes from the deployment that you call, in place of the `speed` request parameter.

That turns your decision into a choice between deployments. For Claude Opus 5.6 at standard speed, use a `claude-opus-5-6` deployment. If a workload has to stay in fast mode, keep the `claude-opus-5-5-fast` deployment that you already have, which means that the workload remains on Claude Opus 5.5. The advice to remove `speed` from a request body describes how to reach standard speed on the Messages API where that parameter controls it.